**Channel setup in Claude Tag**

Channel setup gives a Slack channel a Claude Tag settings record and an ID in the Claude Tag API, a beta for Claude Enterprise organizations only. It has three routes:

- A person sets the channel up in claude.ai.
- Claude is used in the channel for the first time, which usually happens when a person adds Claude to it in Slack.
- A developer calls Set Up Slack Channel, supplying the workspace ID and channel ID that Slack itself assigned.